Last week a mobile-app localization agent got a small cost tweak, and its eval scores have slid since. The agent uses a cheaper Claude model for the loop and can ask a frontier Claude model for help. The only change was a lower effort setting.

In this setup, known as the advisor pattern, the cheaper model is the executor and the frontier model is the advisor. The fragile variable is the consult rate, the share of tasks on which the executor asks. Lowering effort can drop a pairing from consulting on most tasks to consulting on almost none, and the pairing then scores below the executor alone.

The developer should count consults per task at the old and new effort settings. If the rate collapsed, the effort change gets reverted. Any later effort sweep on this Claude API agent should report consult rate next to pass rate and cost per task.